**I added `agent.thinking` to `event_deltas[]` in Claude Managed Agents, expecting to watch the reasoning scroll by. No text shows up. Bug?**

That is the intended behavior. In Claude Managed Agents (beta), previewing `agent.thinking` yields only an `event_start` event, which signals that a thinking block has started. No `event_delta` events, the ones that carry text fragments, come after it.

Waiting for the end won't reveal the reasoning either. The buffered `agent.thinking` event that concludes the preview is a progress signal and carries no thinking content. You can use the pair to drive something like a "thinking" indicator. Incremental text is available only for previews of `agent.message`, the agent's response.